**Q: Just checking before I run it: the Prior Authorization Review skill pauses after intake and asks me before moving to the next stage, right?**

It does. At Step 9, the last step of Subskill 1 (Intake & Assessment) in this anthropics/healthcare skill, Claude is told to show a concise completion summary. The summary covers the request ID, the member's name and date of birth, the service, the coverage policy match, the count of criteria met, overall confidence, the recommendation with a brief rationale, and the files created (`waypoints/assessment.json` and `outputs/audit_justification.md`). Claude then asks whether to proceed to Subskill 2 (Y/N). Answering Y returns to the orchestrator, which runs Subskill 2. Answering N saves state and exits.